**Q: If the business pulse pulls revenue only from QuickBooks, double-counting can't happen, right?**

It can. The business-pulse skill in Anthropic's Small Business plugin warns that picking a single revenue source is not enough, and its example is QuickBooks itself. According to the skill, QuickBooks' own sales-by-customer summary returns two rows for any customer that has sub-customers or jobs beneath it. One is a summary row for the parent customer, and the other is a separate total row carrying the identical figure. The skill adds that the report's built-in top-customer list includes both rows, so relying on that list doesn't avoid the duplication.